**Retiring a hand-written command loop**

For months, a developer behind a bug-triage service has maintained a loop that asks a model for a shell command, runs it, and pastes the result back. She wants the model to work through a crash report by itself.

Claude Managed Agents, in beta under the header `managed-agents-2026-04-01`, fits this goal. It provides built-in tools that Claude can use autonomously within a session, so the relay code is no longer needed for those tools. The developer still decides what is available, because tools are specified in the `tools` array of the agent configuration. With the Python SDK:

```python
agent = client.beta.agents.create(
    name="Bug Triage Agent",
    model="claude-opus-5-6",
    tools=[
        {"type": "agent_toolset_20260401"},
    ],
)
```

That entry supplies shell, file and web tools. The web fetch and web search tools are not available on Amazon Bedrock.